**The performance-review skill: purpose and modes**

Anthropic's GitHub repository anthropics/knowledge-work-plugins contains a human-resources plugin, and one of its skills, defined in `human-resources/skills/performance-review/SKILL.md`, handles performance reviews. The `performance-review` skill generates review templates and helps structure feedback across three kinds of document: the self-assessment an employee writes, the review a manager writes, and the preparation a manager does for calibration, where a group discusses proposed ratings. A user runs it with the slash command `/performance-review`, and its argument is an employee name or a review cycle.

The skill's description names four situations it serves. Review season has kicked off and someone needs a self-assessment template. A manager is writing a review for a direct report. A manager is preparing rating distributions and promotion cases for calibration. Or someone has vague feedback and wants it turned into specific behavioral examples.

Three modes select the output:

```
/performance-review self-assessment       # Generate self-assessment template
/performance-review manager [employee]    # Manager review template for a specific person
/performance-review calibration           # Calibration prep document
```

When the command arrives without a mode, the skill instructs Claude to ask what type of review the user needs.

The skill also gives instructions for the case where an HRIS (human resources information system) is connected, which it refers to by the placeholder `~~HRIS`. With that connector in place, Claude is told to retrieve prior review history and goal tracking data, and to fill in employee details and current role information ahead of time.